**Size and caching conditions of `race.jsonl` in the Claude Cookbooks**

`race.jsonl`, the final run of the Claude Cookbooks latency optimization notebook, covers 36 settings in 3 rounds. It holds 16,632 task attempts that count, out of 16,632 run. Prompt caching was on for every line. Each setting's cache was written before its tasks started, so no counted attempt found the cache cold.